**`expires_at` on an enrollment URL**

`expires_at` is the field of a `BetaUserProfileEnrollmentURL` object that sets the end of the link's validity. It is a date-time string in RFC 3339 format, for example `2026-03-15T10:15:00Z`, and the object's `url` is valid until that time. The object comes from Create Enrollment URL in the beta User Profiles API, which makes Verification Portal links from Claude Platform on AWS (the Claude API uses action URLs instead).